**Q: How do I install `ant`?**

There are two installation routes for `ant`, the official command-line tool for the Claude Platform: Homebrew and Go. With Homebrew, install it from Anthropic's tap:

```sh
brew install anthropics/tap/ant
```

With Go, you need Go version 1.22 or later already installed on the machine. Then run:

```sh
go install 'github.com/anthropics/anthropic-cli/v2/cmd/ant@latest'
```

Copy the Go module path exactly, including the `/v2` segment and the `/cmd/ant` ending. Check your Go version before choosing that route, because 1.22 is the minimum it requires. Once `ant` is installed either way, `ant auth login` signs you in with your Claude Console account.